# Checklist: the Claude Office add-in in GCC High, DoD and 21Vianet

Anthropic's default multi-tenant Entra (Azure AD) app does not exist in sovereign clouds, so a tenant there has to register its own app for the Claude Office add-in. That is one of two reasons the claude-for-msft-365-install plugin (anthropics/financial-services) gives for a customer-owned app; the other is a token whose `aud` (audience) must match a resource the customer controls. The registration steps match the commercial ones, while the portal and endpoints differ because apps don't replicate across Microsoft national clouds.

**Items that change**

- [ ] Register the app at `portal.azure.us` for US Gov or at `portal.azure.cn` for 21Vianet, and not in the commercial portal.
- [ ] Add `graph_cloud=us-gov-high`, `us-gov-dod` or `china` to the add-in manifest.
- [ ] For US Gov, build the admin consent URL on the sovereign authority: `https://login.microsoftonline.us/<tenant-id>/adminconsent?client_id=<app-id>`.
- [ ] For US Gov, point backend validation at the `.us` host. The issuer (`iss`) is `https://login.microsoftonline.us/<tenant-id>/v2.0`, and the signing keys (JWKS) are at `https://login.microsoftonline.us/<tenant-id>/discovery/v2.0/keys`.
- [ ] Check any AWS OIDC identity provider in the chain for the same host. A validator pinned to `.com` rejects every request.

**Items that stay the same**

- [ ] Add both redirect URIs, `brk-multihub://pivot.claude.ai` and `https://pivot.claude.ai/msal-redirect.html`. They are unchanged because the add-in is served from one domain in every cloud.
- [ ] Place the two URIs under the Single-page application platform. Web and Mobile/desktop are the wrong platforms for them.